**Claude Mythos `thinking` blocks travel forward, not backward**

`thinking` blocks hold a model's reasoning in a Messages API conversation, and between the two Claude Mythos versions they are readable in one direction. Blocks written by Claude Mythos 5 remain usable by Claude Mythos 5.2, so an upgraded conversation retains what was reasoned earlier. Blocks written by Claude Mythos 5.2 are unreadable to Claude Mythos 5. The API handles that case by dropping them, and the request still succeeds.